**Q: Which computer use version goes with Claude Haiku 5.5 on which platform? And where could I run the model at launch?**

The old `computer_20250124` returns a 400 error on Claude Haiku 5.5, and its replacement depends on the platform:

| Platform | Use |
|---|---|
| Claude API | `computer_toolset_20260801` toolset |
| Google Cloud | `computer_toolset_20260801` toolset |
| Amazon Bedrock | `computer_20251124` |

When it launched on October 7, 2026, Claude Haiku 5.5 was offered in five places: the Claude API, Claude in Amazon Bedrock, Claude Platform on AWS, Claude Models on Google Cloud (Google managed), and Claude in Microsoft Foundry. Code that targets both Bedrock and the Claude API has to pick the version per platform.